**Kept or reset: what happens to a setting you didn't send**

A delegation setting that is missing from an agent update ends up with one of two values in Claude Managed Agents (beta): the value saved earlier, or the default. It falls back to the default when the `coordinator` type appears on the agent or in the request, because the block is then replaced as a whole. The saved value survives, whether the setting sits at the top level of `multiagent` or is nested in `workflows` or `subagents`, when agent and request both declare `multiagent_20261001`.